**How long does the gateway keep each developer's running spend numbers?**

Thirteen months by default. The Claude apps gateway stores them in its `spend` table, which holds period-to-date counters for each principal, meaning each developer identity the gateway tracks. The counters are in cents. To change how long they're kept, set `admin.spend_retention_months` in `gateway.yaml`, and the gateway's hourly sweep enforces the window. That same key also governs the `pooled_spend` table of group spend against pooled budgets, so changing it affects both. The caps themselves sit in a separate table, `spend_limits`, and this setting doesn't cover them.